**The same version number doesn't mean the reasoning transfers**

It's tempting to assume that a conversation begun on Claude Opus 5.6 hands its reasoning to Claude Sonnet 5.6, since both are 5.6 models. That move loses the reasoning. A conversation begun on Claude Opus 5, Claude Opus 5.5 or Claude Sonnet 5.5 does keep it after moving to Claude Sonnet 5.6. The deciding factor is whether Claude Sonnet 5.6 can read the earlier model's thinking blocks, the response blocks that hold its reasoning.